**Q: We wrap `ssh` in a shell script on our devices. Now Claude Desktop reports that its SSH sign-in helper isn't working, and password logins fail. Could the wrapper be responsible?**

It could. Select **View details** on the card "Claude's SSH sign-in helper isn't working on this computer" and look for this text on the `What failed:` line:

```text
it cannot reach Claude because ssh's stderr is redirected, for example by a wrapper script
```

If it matches, the helper, which shows the OpenSSH client's prompts, can't reach Claude Desktop because standard error has been redirected. Change the program involved so that it leaves standard error untouched. That program is either the one that your `sshClientPath` setting names or the first `ssh` on the user's `PATH`.